# Troubleshooting: a paid Claude plan shows as free

**Symptom.** You paid for Claude Pro, Max, or Ultra, but the account you are signed in to appears to be a free account.

**Check 1: the email address.** You may have logged in with a different email from the one used to create the paid account. Try signing in with any alternative addresses you might have used.

**Check 2: the payment.** A failed payment method can cause the account to be downgraded. Open Settings > Billing and confirm the status of your recent payment. If the payment method or billing details need correcting on a subscription purchased on the web, update them there:

1. Click "Update" next to your payment method.
2. Enter the new billing details in the payment update form.
3. Click "Update" to save the changes.

The updated payment method is charged at the subscription's next renewal.

**What you can enter.** Subscriptions purchased on the web take credit or debit cards only. For a subscription made through Claude for iOS or Claude for Android, the available payment options are set by the Apple App Store or Google Play.

**What happens to the old card.** Settings > Billing has no separate option for removing a card. Saving a new card replaces the old one for billing purposes, and the page displays only the current default card. A previously used card is no longer charged, although it may remain stored with Anthropic's payment processor. Contact the support team if you need that card fully removed from your account.